**Organization ID on a customer-held EFS key**

The organization ID on a customer-held key for Enterprise Frontier Safeguards (EFS) identifies the platform's organization that carries customer traffic on Claude Platform. Two look-alikes are wrong: the platform's internal organization, and any Anthropic organization that the customer has of its own. To get the value, open the organization settings page in the Claude Console at `https://platform.claude.com/settings/organization` and copy the UUID without the `org_` prefix.